**Checklist after revoking a repository from a Claude Tag Bundle**

Dropping `acme/api` from a list doesn't necessarily end Claude's reach, so ask four questions. Did someone also grant read-only access in claude.ai? Does a different Bundle of the same session grant write access? Has a running session copied files that it keeps? Does the Bundle hold access that reads don't list? Expect a lag too, since sessions in progress get the change but not immediately. All of this holds whether Update Bundle Repositories removed one entry or cleared the list. That request belongs to the Claude Tag API, in beta for Claude Enterprise organizations only.